Subagents in a Claude Managed Agents multiagent session (beta) are the agents that a coordinator delegates to, and they see none of the coordinator's conversation. Each delegated task therefore has to carry what the subagent needs: the paths to work on, the constraints to respect and the format of the report to return. A code review task, for example, would list the changed file paths, the invariants that must hold and a request for file:line findings.